The developer of a budgeting assistant for food trucks wants each owner to pay for their own AI usage. Most requests are plain chat, but one feature has Claude run code to total a month of sales, and she needs to know which calls qualify.

Linked billing, a beta feature of Claude Platform OAuth, lets customers pay through their own Claude organization. Two Claude API endpoints can bill a customer: the Messages API (`/v1/messages`) and OpenAI SDK compatibility (`/v1/chat/completions`). The Messages API has one exception, billable code execution, which the API refuses with a 400 on a request that bills a customer.

She names the owner's user profile (her record for that customer) in the `anthropic-user-profile-id` header, adds the `user-profiles-billing-2026-10-01` beta header, and marks chat requests this way:

```json
"billing_policy": { "bill_to": "user_profile" }
```

Requests that use billable code execution go out with `bill_to` set to `self`, so she pays for those.